**Q: We track assets moving between chains, mostly over CCTP and Wormhole. Does the Allium plugin for Claude have anything specific for that kind of analysis?**

A: It does. The Allium plugin includes `bridge-analysis`, which its marketplace listing describes as a methodology playbook for analyzing cross-chain bridge and messaging-protocol data on Allium. Both protocols you mention are named in the description, along with LayerZero and Across. Beyond those four names, the playbook covers canonical/application bridges and general lock-and-mint flows, so its scope also takes in broader categories of bridge. As a methodology playbook, `bridge-analysis` concerns how to analyze this bridge and messaging data on Allium.